`session.status_idle` is the Claude Managed Agents event that reports a session has gone idle, and output files may not be listed the moment it arrives. A brief indexing lag of about 1-3 seconds separates the event from the files appearing in `files.list`, which is `client.beta.files.list` in the TypeScript SDK's beta namespace. If the list comes back empty, retry once or twice.